**Image inside a document versus page inside a PDF**

Two things that both sit within a document behave differently in a Claude Messages request. A PDF page becomes an image on the server, at a size that you don't choose, and the enclosing `document` block has no way to carry the resize setting. An image content block nested in a document's content is still an ordinary image block, so it can be marked to fail instead of being resized. The setting available to the nested image and unavailable on `document` is `transformations`.